**A full inventory of browser actions**

An operations lead at an online shop is writing an internal guide for staff who want Claude to help in Brave Browser. He needs a complete list of the actions on offer, so the guide promises nothing that is missing.

The Brave (AppleScript) extension for Claude provides ten tools, meaning named actions that Claude can use in the browser. Its listing in the Claude marketplace gives them in this order:

1. `open_url`
2. `get_current_tab`
3. `list_tabs`
4. `close_tab`
5. `switch_to_tab`
6. `reload_tab`
7. `go_back`
8. `go_forward`
9. `execute_javascript`
10. `get_page_content`

Together these ten tools serve the extension's stated purposes of tab management, navigation, page content reading and browser automation in Brave Browser. The operations lead copies all ten names into his guide exactly as written, in lowercase with underscores.